Some support tickets hint at a need without stating it, some are dominated by frustration, and some raise several problems at once. Claude might assign the wrong intent to any of these, and a particular business might see further trouble spots unique to its situation. A developer of a ticket router, such as the `claude-haiku-5-5` classifier in Anthropic's example code, can respond by writing explicit instructions or examples for each scenario into the prompt. This practice is called accounting for expected edge cases.